**Q: Does every Sign in with Claude app follow the same submit-and-wait publishing process?**

Four cases depart from the standard flow in this beta, so check them before publishing an OAuth app:

- **Linked billing:** An app that also offers it follows the Linked billing steps for testing and publishing, and the sign-in rules still apply.
- **Organization-only apps:** When only your organization's members sign in, the app goes live without review, and members can sign in during a change's review.
- **Invoiced billing:** If Anthropic invoices your organization, the app is live on publishing, and changes need no review.
- **EU default workspace:** The Claude Console can't send an app or a change for review, so contact Anthropic support.